Read receipts are the feature a driving-school chain asked for: a green tick once an instructor has looked at the shared lesson-planning project in Claude. The prototype ticks on the first `claude_project_viewed` event and displays "seen 14 times" by counting the rest.

Both labels overstate what the Compliance API Activity Feed reports. Activity types of the form `claude_*_viewed`, among them `claude_chat_viewed`, `claude_file_viewed`, and `claude_project_viewed`, are written whenever a Claude app fetches that chat, file, or project from Anthropic's servers. Each load gets its own record, with repeats left in. The event establishes that an app loaded the content and says nothing about whether a person looked at it.

Wording such as "loaded by an app 14 times" matches the data; "seen" does not.